**Automatic context summaries on bedrock-runtime**

*Our stack uses Amazon Bedrock (bedrock-runtime), and our support bot's chats get very long. Which Claude models there can summarize older turns automatically?*

The feature you want is threshold compaction, enabled with a `compact_20260112` edit in `context_management.edits`. On Amazon Bedrock (bedrock-runtime) it is in beta and listed only for the Messages API, with no Managed Agents entry. These models are covered:

- Claude Fable 5.2, 5.1 and 5
- Claude Mythos 5.2 and 5.1
- Claude Opus 5.6, 5.5, 5, 4.8, 4.7 and 4.6
- Claude Sonnet 5.6, 5.5, 5 and 4.6
- Claude Haiku 5.5

Pay attention to the Mythos line if you use that family: Claude Mythos 5 and Claude Mythos Preview aren't listed for this feature on bedrock-runtime.